**Getting requests to the right team without a human sorter**

Every Monday, a dispatcher at an internet service provider spends her morning dragging weekend help requests into queues: outages, billing, equipment returns, new installs. Volume has tripled since the company expanded, and the developer asked to fix it wants the sorting done automatically.

This is ticket routing, and Claude Platform has a use-case guide devoted to it. The ticket routing guide offers best practices for having Claude classify customer support tickets and route them, and it addresses doing so at scale. Classifying means deciding which category a ticket belongs to, while routing means sending it to the matching destination. Both steps are what the dispatcher does by hand today.

The developer should begin with the guide at https://platform.claude.com/docs/en/about-claude/use-case-guides/ticket-routing, which is one of Anthropic's in-depth production guides.